Marta is building a warehouse assistant on the Claude API. She has finished a Python function that looks up how many units of an item are in stock, and she wonders how Claude is supposed to learn that the function takes an item code.

Her next step is to write a JSON schema for the tool. A tool is a function that she lets Claude call, and the schema tells Claude what arguments that function expects and how to use it. It serves as documentation that Claude reads to understand when and how to call the tool. The order of work is function first, schema second: with the lookup function written, Marta creates a specification with a `name`, a `description` and an `input_schema` that describes the item code argument.